**If a repo is unreachable, will my Managed Agent burn half a run before noticing?**

I've been assuming attached resources load lazily in Claude Managed Agents, so a dead GitHub link would blow up mid-task.

**Answer:** They don't load that way. Managed Agents resolves a session's resources (its attached files, GitHub repositories and memory stores) during session creation. An unreachable repository or a bad `file_id` therefore surfaces on the create call itself, not partway through the run. In the TypeScript SDK, this is the call where the problem appears:

```ts
const session = await client.beta.sessions.create({
  agent: agent.id,
  environment_id: envId,
  resources: [
    { type: "file", file_id: file.id, mount_path: "/data.csv" }
  ],
});
```

Resolving resources is separate from provisioning the sandbox: without `initial_events`, the session is only registered at this point.